**Q: I'm new to these documents. What goes in the block at the very top of the equity research tear sheet that the S&P Global plugin produces?**

That block is the Company Header. The tear-sheet skill in the S&P Global plugin (anthropics/financial-services) defines it for the Equity Research Tear Sheet as a compact key-value block, meaning labels paired with values, rendered as a two-column table without borders.

The left column identifies the company: ticker with its exchange, sector / industry, and HQ. The right column carries market data: stock price, 52-week range, market cap, EV (enterprise value), shares outstanding, and beta. It comes first in the skill's priority order of sections.